# Return and Space with a screen reader in Claude Slides and Claude Design

Return keeps its role in Claude Slides and Claude Design when a screen reader is running. Press it to go into a slide or an artboard, and to choose what to comment on. For buttons there are two options, since either Return or Space presses a button. On Windows keyboards, Return is the key labeled Enter.